Students first observe, then source or contextualize, then corroborate and link their findings to the question the lesson investigates: that is the scaffold for the 2–3 guided analysis questions in a social studies lesson. This work follows a background phase of no more than half a page of labeled chunks for the teacher to say, and precedes discussion and the exit ticket. The `k12-lesson-plan-creation` skill in anthropics/k12-teacher-skills calls the whole run the "Lesson sequence" and requires its minutes to add up exactly to the class period.